Before signing off on a shortlist of hospitals for an upcoming study, a medical director wants to know what put some locations above others. His planning team produced the ordering with a Medidata tool, and he asks what that tool takes into account.

The tool is Predictive Site Ranking, one of the two sets of tools in Medidata's MCP, alongside Platform Help. Medidata's plugin listing in the Claude marketplace on claude.com states the basis of the ranking: clinical trial sites are ranked on indication, past performance, and various study criteria. Indication here means the condition that the study addresses.

Those inputs serve a stated purpose. The listing says Predictive Site Ranking enables Intelligent Trials customers to predict, during protocol planning, which sites align with enrollment goals, so the director can read the shortlist as a prediction of fit with the study's enrollment goals.